A studio building an interactive fiction game routes all Claude API calls through its own request layer. Now and then a player's turn is declined and the story stalls. The developers want to rescue those turns while keeping the logic in code they control.

Claude Platform documents a do-it-yourself pattern for a refusal, meaning a declined request. It has three steps. First, detect the refusal in your own code. Second, send the request to a second model. Third, keep the conversation on that second model. For the game, the player's later turns go to the model that took over.

This own-retry approach sits alongside two other ways of falling back: server-side fallback and client-side fallback through SDK middleware. The worked example, "Retrying a refused request on another model," is at https://platform.claude.com/docs/en/build-with-claude/refusals-and-fallback/examples/retrying-a-refused-request-on-another-model.